**Default keys for moving through lists in Claude Code**

Three keys move down one option in a Claude Code list: Down, J and Ctrl+N, all bound to `select:next`. Up, K and Ctrl+P go the other way through `select:previous`. PageUp and PageDown move by a page (`select:pageUp`, `select:pageDown`), while Home and End jump to the first and last option (`select:first`, `select:last`). Enter confirms the choice with `select:accept`, and Escape backs out with `select:cancel`. All of these actions sit in the `Select` keybinding context.

```json
{
  "bindings": [
    { "context": "Select", "bindings": { "o": "select:accept" } }
  ]
}
```